Protected health information (PHI) is the deciding condition on Claude Platform. Only an organization that doesn't process PHI gains access by accepting the terms for the Enterprise Frontier Safeguards (EFS) beta. Signing a Business Associate Agreement (BAA) with Anthropic leaves that limit in place. A company holding a BAA also can't currently use EFS on Claude Models on Google Cloud (Google managed), and the same is true on Amazon Bedrock.